Effort, the setting that changes how often and how deeply Claude thinks, has calibrated levels: `low`, `medium`, `high`, `xhigh` and `max`. That calibration makes it the preferred way to steer adaptive thinking on Claude Platform, ahead of prompt wording, which is sensitive to exact words. Adaptive thinking leaves the final decision to Claude on each request, so no effort level guarantees a thinking block.